**Q: I've been in FP&A for years. What specifically has Anthropic's Finance team set Claude up to do?**

Anthropic's Enterprise AI Transformation Guide says its Finance team built custom prompts for Claude that do three things: extract key metrics from quarterly results, flag anomalies requiring investigation, and draft narrative explanations of variance analysis. Financial analysts also use Claude to automate routine reporting, generating executive summaries from complex datasets that Anthropic says previously required days of manual compilation. In its work with business units, Finance uses Claude to translate technical financial concepts into clear business language, which Anthropic says makes that partnership more effective.